Nobody has to pick a number of thinking tokens in advance when Claude sizes its own reasoning to each request. A difficult question is worked through at length, while an everyday one comes back quickly. This per-request behavior on Claude Platform is called adaptive thinking. Developers who want more or less reasoning influence it through effort and through what they write in the prompt, rather than through a budget.